**My Claude Managed Agents account is filling up with near-identical agents. My Python function creates an agent and then a session on each invocation. Related?**

Directly related. Calling `agents.create()` on every invocation accumulates orphaned agents, and each run also pays the create latency for nothing. In Claude Managed Agents (beta), setup and runtime should be separate: the agent is created once, and only the session is created per run.

Move agent creation out of the hot path, either into a setup script or behind a guard like this Python one:

```python
if agent_id is None:
    # setup: call client.beta.agents.create() here and persist the returned ID
    ...

# runtime: call client.beta.sessions.create() with the stored agent_id
```

The guard depends on `agent_id` being saved somewhere that survives between invocations, so that later runs load it and skip the setup block.